# Local and Remote Video in a Zoom Video SDK Web App

A Zoom Video SDK web app displays video through the media stream, the object returned by `client.getMediaStream()`. According to the session join pattern in the Zoom plugin (anthropics/knowledge-work-plugins on GitHub), that method may be called only after `client.join()` has completed, so all of the rendering described here happens after the join.

Local video is under the app's direct control. The plugin's React example awaits `stream.startVideo()`, reads the user's ID from `client.getCurrentUserInfo()`, and calls `stream.attachVideo(currentUser.userId, VideoQuality.Video_360P)`. That call returns an element, which the component appends to its video container. Beside the container is a Leave button that calls `client.leave()`.

Remote video is driven by events. The pattern lists "event-driven" among its key points, meaning that listeners must be set up to handle participant video. The React example listens for `peer-video-state-change`, whose payload carries an `action` and a `userId`:

```typescript
const handleVideoChange = async (payload: { action: string; userId: number }) => {
  const { action, userId } = payload;
  if (action === 'Start') {
    const element = await stream.attachVideo(userId, VideoQuality.Video_360P);
    videoContainerRef.current?.appendChild(element);
  } else {
    await stream.detachVideo(userId);
  }
};

client.on('peer-video-state-change', handleVideoChange);

return () => {
  client.off('peer-video-state-change', handleVideoChange);
};
```

A `'Start'` action attaches the participant's video, and any other action detaches it. The enclosing effect registers the handler only when both the client and the stream exist, and its cleanup removes the handler with `client.off`.

Two further key points accompany this one. On a mid-session join, the app must manually render the videos of participants who are already present, and errors from joining should be handled gracefully.